**`tail` and `type` commands for Claude Desktop MCP logs**

The `tail` command lists recent Model Context Protocol (MCP) log entries from Claude Desktop and then follows along as new ones are written. It is the command for macOS and Linux, with a different log path on each.

macOS:

```bash
tail -n 20 -f ~/Library/Logs/Claude/mcp*.log
```

Linux:

```bash
tail -n 20 -f ~/.config/Claude/logs/mcp*.log
```

Windows uses `type` in PowerShell, which displays recent logs only and does not follow new entries:

```powershell
type "$env:AppData\Claude\logs\mcp*.log"
```